**Loading a benchmark dataset for Claude agentic search evaluation**

When a dataset is loaded into the Claude Cookbook's Python agentic search harness (June 25, 2026, built on the Messages API), its columns must be mapped so that each row provides `problem`, `answer`, and `answer_type`. This step applies to both public benchmarks the harness targets. The 900-question set found on Kaggle Benchmarks is DeepSearchQA, and the 1,266-question set from OpenAI's Wei et al., 2025 is BrowseComp.